**Worked example: a reading lesson on "Ain't I a Woman?" in k12-lesson-plan-creation**

Suppose a high school teacher asks the `k12-lesson-plan-creation` skill, from anthropics/k12-teacher-skills, for an English language arts lesson on Sojourner Truth's 1851 "Ain't I a Woman?", which the skill's ELA reference describes as public domain. At Step 5 (Output), the skill directs Claude to fill in `shared` in `lesson.json` and then build `documents[]`.

First come the identifiers: `shared.subject` is `"ELA"`, and the chosen CCSS-ELA standard is copied word for word into `shared.standard_code` and `shared.standard_text`. Since the text can be reproduced, it gets its own key, `shared.passage`, shaped as `{type: "source_card", title, author, excerpt}`. Had the teacher brought a copyrighted or teacher-supplied text, it would be left unreproduced and named instead, with title, author and location, in Materials and in the phase using it.

Each text-dependent question or writing task is stored as `shared.q1`, `shared.q2` and onward to `qN`, with the prompt under `student` and, optionally, what a strong answer cites under `teacher`.

Because this is a 3–12 reading lesson, a `student_materials` document is emitted, and because the passage is reproduced, a `source_packet` holding just `from_shared:passage` joins it. The student page starts from this layout, which is meant to be adapted:

```
sections:
  "Before you read"        from_shared:anchor_task ; answer_box if a written prediction
  "Text"                   from_shared:passage   (omit when the text isn't reproduced)
  "Read and respond"       for each question k:
                             group[ {type: from_shared, key: qk, label: "k"},
                                    answer_box ]
                           page_break
  "<exit heading, kid-facing>"     group[ from_shared:exit_ticket, answer_box ]
```

Here the "Text" part stays in, every numbered question sits with its own answer box, and the exit ticket appears after the page break.